Testers of a fitness coaching app send in a screenshot: where Claude's halted reply used to be, the chat bubble reads "null". The developer had wired the bubble directly to the reason text returned by the Messages API.

When a safety classifier stops a response, the stream ends as a streaming refusal, and the `message_delta` event carries `stop_reason` `"refusal"` along with `stop_details`. That object has a `category` and an `explanation`, but these fields can be `null`. An app can't count on them for its notice.

The coaching app should keep a message of its own ready, for example "This response was stopped. Try rephrasing your message." It detects the refusal from `stop_reason`, replaces the partial text, and uses its own sentence whenever `explanation` is `null`. Any code that branches on `category` needs a path for `null` as well.